**I started a Code session without picking a folder and Claude wrote some files. Are those safe from auto-deletion?**

Don't count on it. When you start a Code session in Claude Desktop on third-party (3P) without choosing a folder, the app makes a private folder for it. Once automatic deletion removes the idle session, the app deletes that private folder too, with every file in it.

Two conditions keep the folder. If another session still uses it, the folder stays. And in Claude Desktop 19.28495.1 or later, the app keeps both the session and its folder while any file in the folder has changed within the retention period, which `codeSessionRetentionDays` sets.